**A renovation thread that runs for months**

Homeowners and contractors use a renovation app to discuss one project with an AI assistant, starting from a long specification and adding messages for weeks. The prototype, built on a small language model, struggles with the full specification and contradicts earlier decisions late in the thread.

The property to check is the context window, the amount of text a model can look back on and reference while generating. It acts as the model's "working memory". A smaller window might limit how well a model handles long prompts or stays coherent through an extended conversation, which matches both symptoms. A larger window lets a model process and respond to lengthier, more complex prompts.

When evaluating Claude for this app, the developer should weigh the specification plus the expected conversation against the size of the context window.